**`claude -p "your message" --cloud <session-id>`**

This Claude Code CLI command sends a follow-up message to a cloud session that is already running. A cloud session is a Claude Code session that executes on cloud infrastructure instead of your own machine. The command queues exactly one message into the session named by `<session-id>` and then exits, without waiting for Claude to reply.

```bash
claude -p "your message" --cloud <session-id>
```

You must be logged in with `claude auth login`, and `--cloud` requires a claude.ai account.